**`merchant-mcp-server` and its tool descriptions (anthropics/commerce-agents)**

`merchant-mcp-server` is the reference MCP (Model Context Protocol) server for the Managed Agents version of the merchant agent in anthropics/commerce-agents. It sits over a `MerchantBackend` and is the part a deployment replaces. At startup it reads its tool descriptions from the registry, `merchant_agent.tools.registry`. It is started with:

```bash
python merchant-agent/managed-agents/merchant-mcp-server/merchant_mcp_server.py
```